Cell notes are where the tabular-review skill's Google Sheets spec (corporate-legal plugin, Anthropic's claude-for-legal repository) places quotes from the reviewed documents. It chooses notes over comments because notes are persistent annotations, whereas comments are collaboration threads. Notes surface on hover and export to `.xlsx` as comments. They are per-cell and invisible in print, so if the output will be printed or turned into a PDF, the quotes should also be written into the `Flags` sheet.